**Who hosts the document that identifies Claude to an authorization server?**

Anthropic does. A developer whose remote MCP server is added to Claude as a custom connector may see Claude identify itself to the authorization server with a metadata document, and that document is hosted by Anthropic on Claude's behalf. It is called the Client ID Metadata Document, or CIMD, and the matching authentication type is `oauth_cimd`. Claude normally uses it only when the authorization server's metadata advertises the values that CIMD needs, and otherwise falls back to Dynamic Client Registration (DCR).